The TomTom Maps plugin for Claude lists 15 tools on its Claude marketplace page. In the order given there, they are:

- tomtom-geocode
- tomtom-reverse-geocode
- tomtom-fuzzy-search
- tomtom-poi-search
- tomtom-nearby
- tomtom-poi-categories
- tomtom-area-search
- tomtom-ev-search
- tomtom-search-along-route
- tomtom-routing
- tomtom-reachable-range
- tomtom-ev-routing
- tomtom-traffic
- tomtom-dynamic-map
- tomtom-data-viz

Every name begins with the prefix `tomtom-`.